**`kms:DescribeKey`, `kms:Encrypt` and `kms:Decrypt` on Claude Platform on AWS**

These three permissions are what your signed-in principal needs on a key to attach it as a customer-managed encryption key (CMEK) on Claude Platform on AWS. The key has its own requirements: it must be enabled, single-Region, and located in the same AWS account and region as the workspace. Claude Platform on AWS offers no **Verify** step, so any unmet requirement first shows up when you attach the key.